Two minutes is how long the suggested first task is said to take for a new user of Anthropic's commercial-legal plugin. That task is triaging an inbound NDA the user already has waiting, which gives a quick feel for how the newly recorded playbook of contract positions reads. As an alternative, Claude offers to choose a first task from whatever is on the user's plate. Both suggestions come from the plugin's `cold-start-interview` skill in the claude-for-legal repository.